**I've run developer tooling for years, and my first question with any agent is who decides which tools it has. Can we control that centrally for Claude Code?**

Yes, Managed MCP is the control for that. It gives an organization central control of the Claude Code agent's tool surface, meaning the set of tools available to the agent. When a platform team wants that decision made in one place for the organization, Managed MCP is the feature to set up. In the rough rollout order given by the Claude Academy AI-native SDLC playbook, it follows plugins and private marketplaces and precedes enterprise deployment and enterprise network configuration.